# Code review: a script that lists pending connector requesters

A teammate in a Claude Enterprise organization wrote a shell script to see which members are waiting for one directory connector. It calls the Claude API's List Connector Request Requesters endpoint, part of the beta Connectors API, which Claude Platform (Claude Console) organizations and organizations with HIPAA readiness enabled cannot use.

```bash
curl https://api.anthropic.com/v1/organizations/connector_requests/$DIRECTORY_CONNECTOR_ID/requesters \
    -H 'anthropic-version: 2026-10-21' \
    -H 'anthropic-beta: ce-connectors-2026-09-16' \
    -H "Authorization: Bearer $ANTHROPIC_API_KEY"
```

**The call itself is valid.** The path and headers are correct, including the required beta header.

**It returns more than pending requests.** With no `status[]` parameter, the response mixes `approved`, `denied` and `pending` entries. Add `status[]=pending`. If the script later needs only certain people, `actor_ids[]` takes up to 100 user IDs prefixed `user_`.

**It reads only the first page.** `limit` defaults to 20 and accepts 1 through 100. Raise it, and whenever `next_page` in the response is a string, repeat the call with that opaque cursor as `page`. A null `next_page` leaves no cursor to pass.

**It ignores failures.** Besides the general HTTP errors, this endpoint can answer HTTP 400 with the code `too_many_connector_requests`. Log `error.details.error_code` from the response body so that this case is identifiable.

The revised first request:

```bash
curl -G https://api.anthropic.com/v1/organizations/connector_requests/$DIRECTORY_CONNECTOR_ID/requesters \
    --data-urlencode 'status[]=pending' \
    --data-urlencode 'limit=100' \
    -H 'anthropic-version: 2026-10-21' \
    -H 'anthropic-beta: ce-connectors-2026-09-16' \
    -H "Authorization: Bearer $ANTHROPIC_API_KEY"
```

Follow-up requests add `--data-urlencode "page=$NEXT_PAGE"`, where `NEXT_PAGE` holds the previous response's `next_page`.